Fiverr's MCP is an integration listed in the Claude marketplace on claude.com, where it carries the tagline "Find and hire freelancers" and an "Add to Claude" option. According to its listing, it helps users find and hire freelancers for any project directly from the conversation, so the search for talent takes place while the user is talking with Claude.